Two parts of Omar's tutoring web app both need the object that runs the video session, and he worries that asking for it twice will produce two competing copies. With the Zoom Video SDK for Web, it will not. According to the API reference in the partner-built Zoom plugin for Claude, `VideoClient` is a singleton, a single shared instance, and the static method `ZoomVideo.createClient()` either creates it or returns it. When he is finished with the client, `ZoomVideo.destroyClient()` destroys the instance and returns `Promise<void>`. To see which SDK release is loaded, he reads `ZoomVideo.VERSION`, a string.

```typescript
const client = ZoomVideo.createClient(); // creates or returns the singleton
console.log(ZoomVideo.VERSION);          // SDK version string

await ZoomVideo.destroyClient();         // Promise<void>
```